**Frequently asked questions about configuring threshold compaction**

These answers cover threshold compaction in the Claude Messages API, a beta feature (header `compact-2026-01-12`) in which the API summarizes older context once a request's input grows large enough. You enable it with an entry in `context_management.edits`.

*What is the smallest valid entry?*
It is `{"type": "compact_20260112"}`. The `type` string is the only required field, and it must have exactly that value. Three optional fields can join it: the object `trigger`, the boolean `pause_after_compaction` and the string `instructions`.

*If I leave out `trigger`, when does summarization start?*
At 150,000 input tokens, because the default is `{"type": "input_tokens", "value": 150000}`.

*Can I trigger on the number of turns or tool calls?*
No. The single supported trigger type is `input_tokens`. You can change its `value`, provided that it is 50,000 tokens or more.

*Who decides what goes into the summary?*
While `instructions` keeps its default of `null`, a built-in prompt does. That prompt differs from model to model. Every version has Claude wrap its summary in `<summary></summary>` tags and record what a later context window needs in order to carry on with the task. One version names the state, the next steps and the learnings as things worth writing down.

*Does the response stop once the summary exists?*
Not by default. With `pause_after_compaction` at `false`, the API carries straight on with the response, using the compacted context.

*Why would I set it to `true`?*
The API then halts after generating the summary, which gives your application a chance to insert content blocks before the response continues. Typical additions are recent messages that you want preserved, or messages that carry specific instructions.